Tag keys for Usage and Cost Analytics API reports by project tag (beta, Claude Enterprise) are derived from display names. Look up the name of the tag, a label for claude.ai projects, on the tags page under **Organization settings** in claude.ai, at claude.ai/admin-settings/tags. Convert it to lowercase and put an underscore in place of each space. **Cost code** turns into `cost_code`, which then goes inside the brackets of the group-by value `tags.claude_project[cost_code]`.